**Q: `group_by` syntax for claude.ai project vs. tag? And is `claude_project` a placeholder for my project's name?**

It isn't a placeholder: type `claude_project` exactly as written. The part you replace is the tag key inside the brackets.

In the Usage and Cost Analytics API (project and project tag reports are in beta, for Claude Enterprise only), `group_by` accepts `claude_project_id` to group by claude.ai project and `tags.claude_project[cost_code]` to group by the value of a project tag, the key-value label on a project. Send one of them or both. For a tag key of `cost_center`, the Python argument can take any of these forms:

```python
group_by=["claude_project_id"]
group_by=["tags.claude_project[cost_center]"]
group_by=["claude_project_id", "tags.claude_project[cost_center]"]
```